Hive-scale uploads at a beekeeping cooperative are slow, and the Python developer wants proof in the logs that a new session lets the agent keep chatting while readings load. In Claude Managed Agents (beta), that behavior is called async tools, and it is one argument on the create call. Given an already configured `agent` and `environment`:

```python
session = client.beta.sessions.create(
    agent=agent.id,
    environment_id=environment.id,
    async_tools={"type": "enabled"},
)
print(session.id, session.async_tools.type)  # sesn_01... enabled
```

The printed line holds a session ID starting with `sesn_` and the value `enabled`. Other SDKs spell the field differently: Java and PHP use `asyncTools`, while C# and Go use `AsyncTools`. This request sets no session budget. Async tools can add runtime and token costs, and neither the setting nor a budget can be applied later, so a budget would have to join this same call.